Priya, a backend developer, clicks through approval boxes in her editor all day and worries that one quick "yes" could remove files she still needs. She uses Claude Code, Anthropic's agentic coding tool, through its VS Code extension, and wants the prompts to tell her plainly when an answer can destroy something.

Claude Code 2.1.336 made two changes to the extension's permission prompts, the boxes that ask before an action goes ahead. First, a prompt now warns before a worktree removal discards work, so Priya sees that warning before she answers. Second, the "allow all edits" answer now says that it also allows deletes. The name mentions only edits, and the new wording spells out that choosing it permits deletion too.

Priya reads the text on that answer and picks it only when she accepts both edits and deletes.